**Do you still need approval handling with server-evaluated Managed Agents tools?**

Yes. Delegating tool-call evaluation to the server in Claude Managed Agents leaves some calls for the client to decide. A call can be held because the server came to no determination on it, and the session then pauses in the same manner as under the `always_ask` policy. Your application answers with a `user.tool_confirmation` event, so one approval handler serves both policies. This case is the "pauses" outcome of the `auto` permission policy.